**Q: What belongs under the confidentiality heading of the FDA protocol template bundled with the clinical-trial-protocol skill?**

A: That heading is Section 10.1.3, Confidentiality and Privacy, in FDA-Clinical-Protocol-Template.md, an asset in Anthropic's anthropics/healthcare GitHub repository. It describes the protections for keeping participant data confidential, including but not limited to forms, records and samples, and the protections for participant privacy. The template's instructions ask you to include procedures for maintaining participant confidentiality, privacy protections, any special data security requirements, and record retention per the sponsor's requirements. Example text follows the instructions, with a warning that customization will be required to address every aspect that should be included.